# Decision guide: diagnosing a troubled Anthropic federation issuer

A federation issuer is an external OIDC identity provider trusted for token exchange through the jwt-bearer grant. The `anthropic_federation_issuer` data source in the Anthropic Terraform provider exposes attributes that show its condition. The questions below work through them.

**Is `archived_at` set?** If so, all rules that reference this issuer reject token exchange.

**Is `jwks_polling_disabled_at` set?** A value here means that Anthropic's JWKS poller, which fetches the issuer's JSON Web Key Set of signing keys, has paused polling for this issuer after repeated fetch failures.

**What does `poll_status` report?** `consecutive_failures` is the number of fetches that have failed in a row since the last success. `last_fetched_at` shows when the most recent successful fetch completed. `next_poll_at` shows when the next fetch is scheduled, and it is null while polling is paused.

**Has the upstream JWKS endpoint been fixed?** Polling is re-enabled once that repair is done, by sending this through the issuer update endpoint (POST):

```
jwks_polling_disabled: false
```

**Which caller can send it?** The answer depends on the scopes of the rules that the issuer backs. When the issuer backs a rule with any scope other than `workspace:developer` or `workspace:inference`, an OAuth caller cannot send `jwks_polling_disabled: false`. In that case a Console session must be used.